# Code review: error handling in a Plugin upload script

This shell script uploads a Plugin for a Claude Enterprise organization with the Plugins API's Create Plugin endpoint. The API is unavailable to Claude Platform (Claude Console) organizations and to those with HIPAA readiness enabled.

```bash
for attempt in 1 2 3; do
  status=$(curl -s -o out.json -w '%{http_code}' \
      https://api.anthropic.com/v1/organizations/plugins \
      -H 'anthropic-version: 2026-10-21' \
      -H "Authorization: Bearer $ANTHROPIC_API_KEY" \
      -F 'files[]=@plugin.zip')
  [ "$status" = 503 ] || break
done
[ "$status" = 200 ] || echo "failed: $status"
```

**Blocking: the loop repeats every 503.** A 503 carrying `registration_pending` means the Plugin and its version are already stored, though claude.ai cannot use them yet. The second pass would collide with what the first saved and return `plugin_name_taken`. Take `plugin_id` and `plugin_version_id` from `details`, then create a version on that stored Plugin to finish the job.

**Blocking: the error code is thrown away.** The endpoint's own codes are at `error.details.error_code`:

```bash
code=$(jq -r '.error.details.error_code // empty' out.json)
```

Keep a default branch, since general HTTP errors are possible here as on any method.

**Handle the name conflict.** A 409 with `plugin_name_taken` says the target marketplace already holds the manifest's `name`. `details.plugin_id` points to the Plugin that has it, but that value can be absent, so allow for an empty result.

**Improve the log line.** "failed: 400" hides whether the cause was `cmek_key_disabled` or `cmek_key_network_blocked`, which use the same status. "failed: 403" may stand for `sandbox_egress_restricted`. Print `$code` beside `$status`.